Worker sub-agents have no library at hand, so a request to reproduce a published proof from memory leaves them nothing to reason with. For that reason the judge that plans late rounds is told not to pose such a task for the goal or for any other result, although a worker may still call on known theorems while attacking a statement. The instruction belongs to the Escalation rule of `/math-proof:siege`, the multi-agent skill in the math-proof plugin.